`status: "failed"` is how a `tool_result` block that uses the async tools `status` field reports failure in the Claude Messages API. The block can't have `is_error` as well. Even `is_error: false` counts, and the request gets the 400 error `` `status` and `is_error` cannot be sent together ``. Keep `status` and remove `is_error`. Where an SDK helper sets `is_error` on its own, build the `tool_result` block yourself without the helper.